**Q: Looking at some older TypeScript Agent SDK code, I see `await using session = ...` and nobody ever closes the session. Is that a leak?**

It isn't. `await using` is a TypeScript feature for automatic resource cleanup, and a V2 session declared with it closes itself when the enclosing block exits:

```typescript
import { unstable_v2_createSession } from "@anthropic-ai/claude-agent-sdk";

await using session = unstable_v2_createSession({
  model: "claude-opus-4-7"
});
// Session closes automatically when the block exits
```

The syntax needs TypeScript 5.2 or later. On an older TypeScript version, or if you hit compatibility issues, switch to manual cleanup by declaring the session with `const` and calling `session.close()`.

That code uses the V2 session API, which ships through Agent SDK 0.2.x and was removed in 0.3.142 in favor of `query()`.